An OAuth app for signing in with Claude (beta) is created in a Claude Console organization. A claude.ai organization is not the place for it. The Console organization must be on the first-party Claude API (`api.anthropic.com`), and the person who creates the app needs the Admin role there. Customers who use Claude only through a cloud platform create a separate organization on the Claude API to hold the app.